**How do I check on a Message Batch I already submitted to the Claude API? Which endpoint is it?**

Send a GET request to `/v1/messages/batches/{message_batch_id}`, putting the ID of your batch in place of `{message_batch_id}`. The endpoint is called Retrieve a Message Batch, and its beta API reference gives the return value as a `BetaMessageBatch` object. That object describes the batch itself, with fields such as `id`, `processing_status`, `request_counts` and `results_url`.

```bash
curl https://api.anthropic.com/v1/messages/batches/$MESSAGE_BATCH_ID \
    -H 'anthropic-version: 2026-10-21' \
    -H "Authorization: Bearer $ANTHROPIC_API_KEY"
```

A successful call answers with HTTP 200 and the batch object as JSON. Keep in mind that the results of the batch are not in this response; you fetch them with a separate request to `results_url`.